From weeks to hours is the reduction in development time that Anthropic reports for many, though not necessarily all, of one education customer's projects after it adopted Claude. The figure appears among the results listed in Anthropic's case study of that customer, alongside productivity and automation gains. The company in question is Super Teacher, Tim Novikoff's AI tutoring platform for elementary schools.